**Sarek 3.7.1, one sample, germline variants. Command?**

Anthropic's Bio-Research plugin gives this command for single-sample germline calling in its nf-core/sarek reference:

```bash
nextflow run nf-core/sarek -r 3.7.1 -profile docker \
    --input samplesheet.csv --outdir results --genome GRCh38 \
    --tools haplotypecaller,snpeff
```

The `-r 3.7.1` flag pins the pipeline release and `-profile docker` selects the Docker profile. Samples come from `samplesheet.csv`, output goes to `results`, and the genome is `GRCh38`. Two tools are named in the comma-separated `--tools` list: `haplotypecaller`, which is GATK HaplotypeCaller and calls the germline variants, and `snpeff`, which provides functional annotation.